The signed-off plan for tuning a Claude-powered library catalog assistant lists 75 cases. Just before the pass, a dry run reports 68, and the runner logs a yellow warning and prepares to carry on.

Under eval hill-climbing (changing a Claude-powered app each round and re-scoring it on a fixed eval), the pass ends there. Before every full pass, the runner prints the scope that it actually resolved: case count × reps × model × estimated cost, where reps are the repeats per case. That printout is compared with the approved plan. A dry run that resolves a different case count than the plan is a stop, not a warning. The developer should make the runner halt on the mismatch, find out where the seven missing cases went, and start the pass only when the printed count matches the plan.